Anthropic's road trip planner quickstart runs without a chat framework or a database, because the Claude Managed Agents session serves as the backend. The session's event log is the message list, and the live tokens are its SSE (server-sent events) tail. The browser keeps one httpOnly cookie containing the session id. In the streaming path, the only server code is a thin proxy that keeps the API key out of the browser. The transcript is this call:

```
GET /v1/sessions/{id}/events
```